**Q: Opus 4.6 or Sonnet 4.6 in Claude Code: 1M context automatically? I'm pay-as-you-go.**

Not automatically. In Claude Code, Opus 4.6 and Sonnet 4.6 get the 1 million token context window only through their `[1m]` variant, which you select by appending the suffix to the model name:

```text
/model claude-opus-4-6[1m]
/model claude-sonnet-4-6[1m]
```

Access to that variant depends on the plan, and API and pay-as-you-go users have full access to both models' 1M variants. Subscription plans differ. Opus 4.6 with 1M context is included on Max, Ultra, Team, and Enterprise but needs usage credits on Pro, while Sonnet 4.6 with 1M context needs usage credits on every subscription plan.